**Finding `consecutive_failures`, `last_fetched_at` and `next_poll_at`**

Someone parsing a federation issuer (an external OIDC identity provider registered with a Claude API organization) will find `consecutive_failures`, `last_fetched_at` and `next_poll_at` nested one level down in the example response of `GET /v1/organizations/federation_issuers/{federation_issuer_id}`, the Get Federation Issuer endpoint. The object that groups all three is called `poll_status`:

```json
"poll_status": {
  "consecutive_failures": 0,
  "last_fetched_at": "2019-12-27T18:11:19.117Z",
  "next_poll_at": "2019-12-27T18:11:19.117Z"
}
```